# Decision guide: Claude can't see terminal commands or open tabs in VS Code

From the chat panel of the Claude Code extension for VS Code, Claude can look up your terminal commands and list your open tabs. When that access is missing, start from what exactly is unavailable.

**Are both terminal commands and tabs unavailable?** Check the session and the extension settings:

- Terminal and tab access is not available on Amazon Bedrock, or in other sessions that skip feature flags. Suspect this cause if you use a third-party provider or have turned telemetry off.
- Setting the extension's `claudeProcessWrapper` option also makes terminal and tab access unavailable.

**Are only the tabs missing?** Look at the Attach Open File setting. As long as it is off, Claude can't list your tabs.

**Are only terminal commands missing?** Look at which shell the terminal runs. Claude finds commands through shell integration, a VS Code feature. Two Windows shells lack it:

- Command Prompt
- Windows PowerShell, when it runs under its default execution policy

For a terminal without shell integration, include its output in your message with `@terminal`.

| What is missing | Cause to check |
| - | - |
| Terminal and tabs | Amazon Bedrock or another session that skips feature flags |
| Terminal and tabs | `claudeProcessWrapper` is set |
| Tabs | Attach Open File is off |
| Terminal commands | The shell has no shell integration |